**Design note: moving a Claude Agent SDK agent from Modal to Kubernetes**

*Current state.* Our Python research agent follows tier 2 of the Claude Cookbook's hosting notebook. Modal gives us a public HTTPS URL, scale-to-zero and remote builds, with nothing to operate. It was the right start: we wanted an endpoint quickly, traffic was bursty, and a per-deploy bearer token was enough auth.

*Why change.* We are about to serve several tenants. Needing real multi-tenant isolation is one of the signals to leave Modal; the others are network-level egress control and a platform team that requires workloads on its cluster. Like the Docker server tier (1b), Modal uses the single-container pattern (pattern 4), multiplexing many sessions into one container. We now want each session to have its own blast radius, which is what tier 3 is for.

*What we gain.* Kubernetes brings pod-per-session isolation, an authenticating gateway that scopes sessions to tenants, egress lockdown and a warm standby pool. It fits multi-tenant production, regulated environments and teams already running Kubernetes.

*What we take on.* We will operate the cluster, the gateway and Redis.

*Transcripts.* A `SessionStore` adapter will copy them to shared storage. It is only a mirror: the local disk write comes first every time, and a failed mirror emits `mirror_error` while the agent continues.

*Tracing.* The SDK produces OpenTelemetry spans per turn and per tool call. These variables move from `modal_app.py` to the Deployment (`docker-compose.yml` takes them too), with `server.py` untouched:

```
OTEL_EXPORTER_OTLP_ENDPOINT=http://your-collector:4317
OTEL_SERVICE_NAME=research-agent
```